**`auth.mcp_oauth` in `anthropic_beta_vault_credential`**

The `auth.mcp_oauth` block belongs to the `anthropic_beta_vault_credential` resource of the Anthropic Terraform provider, and it configures an OAuth credential for an MCP server. It accepts five arguments, all of them optional: `access_token_wo`, `access_token_wo_version`, `expires_at`, `mcp_server_url` and `refresh`. The example sets four of them and omits `refresh`.

```terraform
resource "anthropic_beta_vault_credential" "example_beta_vault_credential" {
  vault_id = anthropic_beta_vault.example_beta_vault.id
  auth = {
    mcp_oauth = {
      access_token_wo         = "example_access_token"
      access_token_wo_version = 1
      expires_at              = "2030-01-01T00:00:00Z"
      mcp_server_url          = "https://example-server.modelcontextprotocol.io/sse"
    }
  }
}
```